**Q: Odd bug: no exception, `stop_reason` was `tool_use`, yet the `contents` argument I got was cut short. Eager streaming is enabled. How?**

Malformed JSON can get past the Anthropic Python SDK without an error. Its parser is tolerant, so under `eager_input_streaming` it may hand you a tool input that is silently truncated or has the wrong types. An unescaped quote inside a string is one trigger. The Claude API server doesn't validate input in this mode, and `ValueError` is reserved for JSON the SDK cannot parse at all.

Validate `block.input` before running anything. For a tool that requires `path` and `contents`, one such check is:

```python
args = block.input
valid = (isinstance(args, dict)
         and isinstance(args.get("path"), str)
         and isinstance(args.get("contents"), str))
```

Call the tool only for inputs that pass your validation.